# Troubleshooting: merged policy in Code sessions on the Claude API

This entry covers Code in Claude Desktop on third-party (3P) with the Claude API as the inference provider. It concerns `parentSettingsBehavior`, the Claude Code setting whose `"merge"` value keeps Claude Desktop's policy values alongside a Claude Code policy.

**Symptom: `"merge"` is in the device's `managed-settings.json`, yet Claude Desktop's restrictions are missing.**
Check whether the organization that owns the credential has server-managed settings. Code sessions on the Claude API ask Anthropic for them, and the type of credential makes no difference: a configured API key, a key from a credential helper, and **Sign in with Claude Console** all lead to the request. While server-managed settings apply, Claude Code by default ignores most keys in the local file, OS profile, or `HKLM` registry policy, and a local `"merge"` has no effect. The fix is to set `parentSettingsBehavior` to `"merge"` in the server-managed settings themselves.

**Symptom: after `"merge"` took effect, MCP servers that users added to Claude Code no longer load.**
This behavior is expected when `managedMcpServers` lists a server or `allowedPluginMcpServers` is set. Under either condition, `"merge"` stops Code sessions from loading user-added servers, so review which servers load before you deploy it.

**Symptom: skills that read their own files stopped working.**
Look for `allowManagedPermissionRulesOnly` in the Claude Code policy. With `"merge"`, that key weakens Claude Desktop's `blockReadsOutsideWorkingDirectories` and removes the session's read access to its plugin and attachment folders. Remove the key from the Claude Code policy if you depend on the read block.